Product teams and PMs can check an idea before proposing it if the company's approved, conditional and never AI uses are written down in a shareable form. Anthropic's ai-governance-legal plugin (claude-for-legal repository) offers to produce such a standalone use-case registry and red-lines doc from the answers it has just captured, but only when the user did not upload a registry. The offer comes at the end of Part 3 of the cold-start-interview skill, which also asks whether approvals run through team, legal and board tiers or are decided case by case.